`Prober` and `Reporter` are the two core classes of the Zoom Probe SDK, according to the Probe SDK reference map. That map is part of the probe-sdk skill in the partner-built Zoom plugin for Claude, a plugin for planning, building and debugging Zoom integrations, kept in the GitHub repository anthropics/knowledge-work-plugins. Under its "Core Classes" heading the map lists exactly these two names:

```
Prober
Reporter
```